mabl is described in its Claude marketplace plugin listing as "the test automation harness that closes the loop between application change and verified behavior." The wording is the listing's own characterization of the product. The plugin that the listing presents is the MCP server for mabl, used to author, run, edit and analyze end-to-end tests.